# Troubleshooting: no "Delete" option for a Claude project

**Symptom:** You want to remove a classic project in Claude, but you can't find a way to delete it.

**Cause to check: the project is archived.** Archiving sets a project aside without removing it, and Claude doesn't allow an archived project to be deleted. The option to delete stays out of sight until the project is unarchived.

**Step 1: Unarchive the project.** Open the archived projects tab on the Projects page and locate the project. Click the three dots ("..." button) in the upper right corner, then select "Unarchive."

**Step 2: Delete it.** With the project active again, open it and click the three dots ("..." button) next to the pin. Select "Delete," and when the pop-up appears, click "Yes, delete."

**If you're unsure where to look:** Deletion is offered in two places. One is the project's own page, used in step 2, and the other is the "Projects" page. Both put the command in the three-dot ("...") menu, and both require you to confirm by clicking "Yes, delete" in a pop-up.

**Warning:** Confirming is permanent. The project can't be brought back, and neither can its chats, files, or instructions. If there is any chance you'll need the material, leave the project archived, where you can still access its conversations. Also keep the original of any project that you upgraded, since deleting it removes its chats from the new project too.